Downloading a file's bytes or a batch's results counts as reading on Claude Platform on AWS, and so does viewing skill contents, memory store contents or a session's conversation history. A teammate given the read-only managed IAM policy can do all of this in every workspace, because that policy includes the `Get*` and `List*` wildcards. The policy is `AnthropicReadOnlyAccess`, and its only other grant is `CallWithBearerToken`.